A security auditor named Tomasz asks an operations team exactly what gets checked between the moment an agent session is claimed and the moment it starts running tools.

The team uses the `openshell-policy` quickstart from Anthropic's claude-quickstarts repository, which runs Claude Managed Agents sessions in NVIDIA OpenShell sandboxes. Its `dispatcher/hook.sh` has four steps:

1. `admit` takes the profile (the kind of agent) from the operator's map, reads the agent with the session's token, checks it against the profile, and refuses the session if it has been stopped.
2. `policy` produces a starting policy proved to be inside the signed ceiling, the file stating the most network access that kind of agent may ever hold.
3. `verify` proves the live policy of a new or existing sandbox.
4. `start` makes one last check for a stop.

Stops are therefore checked twice, at `admit` and at `start`.